**Can a model help me sanity-check my own eval? I wrote every label and the rubric for our Claude API summarizer myself, and I've stopped seeing their flaws.**

Yes, and it is worth doing periodically, regardless of what any audit finds. Give a strong model the eval's cases, the rubric and a few graded transcripts, then ask it where a reasonable person would disagree with the label.

A larger version of this check exists for case sets too big to read inline. The eval health checklist audits those in three tiers. Tier 1 runs programmatic checks over the full set, and tier 2 closely reads a stratified sample of twenty to fifty cases. The tier-3 auditor is the scaled-up version of the model review described here.